The knowledge-wiki quickstart in anthropics/claude-quickstarts authenticates through the standard Anthropic credential chain. The client is constructed with no credential arguments and picks up whichever of three options applies to the user: `ANTHROPIC_API_KEY`, set in the environment or in a `.env` file in the quickstart's folder; an `ant auth login` profile, from the `ant` CLI version 2.0 or later; or Workload Identity Federation.